Supporting Claude Code on a remote MCP server takes its own planning, even after a developer has given Anthropic a client ID and secret. Claude Code brings its own Client ID Metadata Document (CIMD) and relies on a loopback redirect instead of that client. The surfaces that do sign in with it are claude.ai on the web, Claude Desktop, Claude mobile and Cowork, which all share the one client entered as Anthropic-held client credentials (`oauth_anthropic_creds`).